Over several months, grant writer Noor has linked Claude to the tools she uses and saved her standard report format for reuse. She asks whether any of that setup will be there when she works inside a Google document.

It will, on one condition. When a user is signed in with their Claude account, the sidebar of the Claude for Google Workspace add-on has the same models, connectors, and skills that they use in Claude. Connectors let Claude pull from sources such as Google Drive or Salesforce, and a skill can hold a format and steps to follow again. Noor opens the sidebar in Google Docs, Sheets, or Slides and signs in with her Claude account. Anthropic described this behavior when it announced the add-on's public beta on October 6, 2026.